**Turning five factors and a category into one number**

To put brand documents, templates and transcripts in a single order, each one needs one number that reflects both its qualities and how far its category is trusted. Recency contributes 0.30, explicitness 0.25, authority 0.20, specificity 0.15 and consistency 0.10, and the sum is then scaled by the category's trust weight:

```
final_score = (recency × 0.30) + (explicitness × 0.25) + (authority × 0.20)
            + (specificity × 0.15) + (consistency × 0.10)
ranked_score = final_score × category_trust_weight
```

This `ranked_score` is the composite calculation of the discover-brand skill in Brand Voice, the Claude Cowork plugin from Tribe AI.